What an overnight speed investigation can deliver depends on one thing that a recruiting firm's developer should check first: whether her Claude API job-ad rewriter has an eval, meaning a test of answer quality.

Left unattended with a budget and an eval, `/claude-api latency-optimize` runs a measured search cut to fit the money. A small budget buys only directions with rough sizes, and the report says so.

With a budget and no eval, the money goes to timing the changes most likely to matter, plus the cheapest quality check that the project allows: old and new outputs side by side on a sample of real inputs, here actual job ads. Every result is labeled "quality not checked" and reported as a direction. None is called a win, because a win needs an eval showing that quality held and a measurement showing that the wait fell.